Kenji manages the outbound gateway at a manufacturing firm. A developer forwards him two log lines about failed connections from coding sessions that never replied. One has a status code, and the other has some error text.

Both come from runners in a Claude Code self-hosted environment (public beta on Team and Enterprise plans), which serve cloud sessions inside the network and receive messages over a streaming response from `api.anthropic.com`. On v2.1.287 or later at the default `--log-level info`, Kenji can read them this way:

* `SSE connect failed (HTTP` and a status code: he should check the proxy's own log. If the proxy answered the request itself, he should let the request through it.
* `SSE connect failed (` and any other text, apart from `no response in 30s`, which has its own checks: the text in the parentheses is the error, and he should look for the same connection in the proxy's log.